A hotel group's cloud team tidies unused resources every quarter. On this quarter's list sit a storage bucket and an encryption key that they set up months ago for a Claude-based guest-review summarizer, along with an access grant to Anthropic. They ask the summarizer's developer to detach the bucket so that they can remove all three.

That bucket is the customer-held bucket for Enterprise Frontier Safeguards (EFS) on Claude Platform, and the developer can't detach it this way. After a workspace uses the bucket, the vendor can't delete its storage destination. The customer should plan to keep the bucket, any key they hold, and Anthropic's access to both. The developer should ask the hotel group to exclude these items from cleanup, and should raise this commitment with future customers before their linked workspace first uses their Amazon S3 or Google Cloud Storage bucket.